**One grammar pipeline, one set of retention terms**

Two Claude features share a grammar pipeline, so what holds for the data of one holds for the other. In both, prompts and outputs go unstored, only the JSON schema is cached (up to 24 hours after it was last used), and restrictions apply to Covered Models. Zero data retention (ZDR) eligibility is qualified. The first feature is structured outputs; the second is strict tool use, set with `strict: true` on a tool.